**Q: I've been assuming the "hard lines" in the Scapegoat plugin for Claude are just written guidance, with nothing that actually stops an edit. Is that how it works?**

No. Scapegoat's listing in the Claude marketplace says the plugin includes a guard that refuses edits that cross a line. The hard lines are the plugin's fixed rules, and the listing gives "test first" and "nothing silent" as examples. An edit that crosses one of them is refused by the guard, per the listing's description. Scapegoat also has a check for the end of a change: no change ends without a commit message and a tag. Both items are required by that check, so a commit message alone does not satisfy it.